An `answer` of `invalid_client` or `invalid_grant` on a call that must work can come from the clocks, when a self-hosted Claude Managed Agents deployment uses Keycloak as its authorization server. The permitted difference between Keycloak and the deployment's servers is under 30 seconds. That limit is one of the setup prerequisites, which also include the deployment's key set file, its issuer URL, and a redirect-free `https` URL for Keycloak.